**What archiving a dependency does to a scheduled Managed Agents deployment**

Archiving a vault, an environment or a subagent that a Claude Managed Agents deployment relies on leads to one failed run in the record, at the next firing, and the deployment pauses itself so that the problem can be repaired and the schedule resumed. Removing the agent itself has a stronger effect. When that agent is archived or deleted, the scheduled deployment auto-archives instead of pausing.